**We call Claude Sonnet 5 through several clouds. Can I use one model string everywhere?**

Almost. The plain ID `claude-sonnet-5` covers five platforms, while the two Amazon Bedrock variants each need a prefixed ID:

| Platform | Claude Sonnet 5 model ID |
| :---- | :---- |
| Claude API | `claude-sonnet-5` |
| Claude Models on Google Cloud (Google managed) | `claude-sonnet-5` |
| Claude Models on Google Cloud (Anthropic managed) | `claude-sonnet-5` |
| Microsoft Foundry | `claude-sonnet-5` |
| Claude Platform on AWS | `claude-sonnet-5` |
| Amazon Bedrock | `anthropic.claude-sonnet-5` |
| Amazon Bedrock (bedrock-runtime) | `global.anthropic.claude-sonnet-5` |

AWS is where mix-ups are easiest. Claude Platform on AWS takes the unprefixed ID, Amazon Bedrock adds `anthropic.`, and the bedrock-runtime variant adds `global.anthropic.` in front of the model name.